Only the first content block of each reply reaches the screen in a bike-share operations console, and dispatchers complain that they see fragments instead of answers. The developer had assumed that a reply was a single piece of text.

The console uses the code execution tool, which lets Claude run commands in a sandboxed container, and that changes the shape of a Messages API response. The commands Claude ran appear as `server_tool_use` blocks, interleaved with their tool result blocks. Claude's text follows them. The top level of the response also carries a `container` object, and its `id` can be reused across requests.

Printing the whole response in Python makes the layout visible:

```python
import anthropic

client = anthropic.Anthropic()

response = client.messages.create(
    model="claude-opus-5-6",
    max_tokens=4096,
    messages=[{"role": "user", "content": "Run code to average these ride lengths in minutes: 12, 31, 8, 44, 19"}],
    tools=[{"type": "code_execution_20250825", "name": "code_execution"}],
)

print(response.to_json())
```

The console should walk through every block and keep the container `id`.